`geo` is an optional string argument of `anthropic_external_key`, the CMEK external key config resource in the Anthropic Terraform provider. It sets the data residency geo, and `"us"` is the only supported value. The argument can be changed only while no workspace, active or archived, has the key as its `external_key_id`. After that, the plan still shows an update, but the API refuses it and the apply fails.

```terraform
geo = "us"
```